Bids keep climbing while a collector talks with an auction-house assistant on Claude Opus 4.8. At the fifth exchange the reserve on a lot is met, and the developer must choose between rewriting the opening instructions and adding something at the end.

Adding at the end preserves the cache. In Claude API prompt caching, a change invalidates only what comes after it, so a message at turn 5 invalidates nothing before turn 5. Editing top-level `system` alters the prefix ahead of the whole history, and every cached turn is reprocessed. Claude Opus 4.8 accepts mid-conversation system messages with no beta header, on supported platforms:

```json
"messages": [
  ...history,
  {"role": "user", "content": "Where does lot 14 stand?"},
  {"role": "system", "content": "The reserve on lot 14 has been met."}
]
```

On Claude Sonnet 5, which lacks them, the update goes in as user-message text.